An office administrator at a landscaping firm asks her contractor for an agent that fills in supplier order forms on the web. Her request is simple: let it type and scroll, but do not offer it script running or file attachments.

The contractor uses the browser toolset of the Claude API's beta Messages endpoint, a `tools[]` entry with `type: "browser_toolset_20260801"` and no `name`. Its optional `configs` object carries overrides keyed by member name, each member being one browser action. The members `scroll`, `scroll_to`, `wait`, `key`, `hold_key`, `type`, `form_input`, `file_upload` and `javascript_exec` all accept overrides there.

He adds keys for `javascript_exec` and `file_upload`, since members disabled through `configs` are removed from the schema served to the model. The rest keep their defaults. Note that the `type` key inside `configs` names a member and is separate from the entry's own `type` field.